A day-by-day spend series for each Claude Enterprise member consists of one row per member per day on which that member had usage. Collecting the full series for everyone requires going through every page of results. To request daily rows from the Usage and Cost Analytics API, set a date range, group by actor, and add `time_bucket_width="1d"`. In the Python SDK, each row's date is read from `starting_at`:

```python
client = anthropic.Anthropic()

for cost_row in client.beta.organization.analytics.cost.list(
    starting_at="2026-06-09T00:00:00Z",
    ending_at="2026-06-23T00:00:00Z",
    time_bucket_width="1d",
    actor_types=["user_actor"],
    group_by=["actor"],
    limit=1000,
):
    print(cost_row.starting_at, cost_row.cost.amount)
```